Each release archive of self-hosted Claude Managed Agents includes documentation, and a rollback relies on one specific copy. For a server that uses workload authorization grants (WAG, in beta), the full rollback steps are in the archive of the release that you're leaving. That is the release you upgraded to, not the older one you're returning to.